Q: Am I right that Serval's help desk bot can't improvise, and sticks to workflows an admin has signed off on?

A: Yes, that matches how Serval describes it on Claude Marketplace. Serval's help desk agent resolves employee requests in Slack or Microsoft Teams, and it does so using only workflows that admins have approved and published. Those workflows come from a separate step: an admin describes the need in plain language, Catalyst (Serval's AI agent powered by Claude) drafts a code-based workflow, and the admin reviews and publishes it. Until a workflow has been through approval and publishing, the help desk agent does not use it to resolve requests.